**Q: What categories does escalation-flagger sort contract issues into?**

There are four. The escalation-flagger skill in the commercial-legal plugin of anthropics/claude-for-legal has Claude characterize each issue as one of these:

- **Dollar threshold:** the contract value exceeds someone's approval authority.
- **Term deviation:** a term falls outside the fallback positions in the team's playbook, so someone more senior needs to decide whether to accept it.
- **Automatic trigger:** one of the always-escalate items is present.
- **Business decision:** the question is not a legal call, so it needs the business owner rather than legal leadership.

This characterization comes before the issue is matched to the escalation matrix and an approver is named.